"A model liked it, so what?" asks the creative lead of an interior-design marketplace. Her developer has shown that a new Claude API prompt scores higher on "elegance" for furniture captions, with the scores coming from an LLM judge, a model that grades another model's outputs. She will not approve the change on that basis.

Elegance is a taste metric: no programmatic check can see it, so the judge's score is all the eval offers. The figure that lets a cautious owner trust such a metric at all is the reported agreement between the judge and independent human labels. The developer should have a person label a few dozen captions independently, run the judge on those captions, and show her the agreement rate alongside the scores. If agreement on clear-cut cases lands well below about 90%, her doubt is justified, and the judge prompt needs another iteration.